Right after Fatima tightened the policy on an AWS KMS key, her provisioning job failed on the call that creates a new project area with that key. She wonders whether to add a separate check for policy mistakes.

Her organization is on Claude Platform on AWS, and the failing call is Create Workspace (`POST /v1/organizations/workspaces`, beta organization API) with `external_key_id` set to the key's ARN. That field attaches a customer-managed encryption key (CMEK) and requires CMEK to be enabled for the organization.

On Claude Platform on AWS, the key is validated against the Workspace at the moment it is attached, so a key-policy problem is reported as an error on that same request. Fatima has her job log the error from the attaching request, then corrects the key policy in AWS and sends the request again.